**Typing the Get chat messages response in TypeScript**

The interfaces below model part of what the Compliance API returns for `GET /v1/compliance/apps/chats/{chat_id}/messages`, an endpoint for Claude Enterprise organizations that needs the `read:compliance_user_data` scope. They follow Anthropic's published example response and leave out some fields.

```typescript
interface FileEntry {
  id: string;
  filename: string;
  mime_type: string;
  size_bytes: number;
  md5: string;
  created_at?: string;
}

interface ArtifactEntry {
  id: string;            // "claude_artifact_..."
  version_id: string;    // "claude_artifact_version_..."
  title: string;         // "Dashboard Requirements Draft"
  artifact_type: string; // "text/markdown"
}

interface ChatMessage {
  id: string;
  role: string;
  created_at: string;
  content: unknown[];
  files?: FileEntry[] | null;
  generated_files?: FileEntry[] | null;
  artifacts?: ArtifactEntry[] | null;
}

interface ChatWithMessages {
  id: string;
  name: string;
  model: string;
  chat_messages: ChatMessage[];
  has_more: boolean;
  first_id: string;
  last_id: string;
}
```

`ChatWithMessages` is one type because one response holds both the chat's metadata and its messages. The messages are ordered by `created_at`, and all of them are present when the request has no `limit`. The last three fields serve paging with `limit`, `after_id` or `before_id` on very long chats. In the example, `first_id` and `last_id` are encoded strings that begin `eyJtc2dfdXVpZCI6`, which is why they share no type with message IDs.

The `| null` on the three arrays is required: `files`, `generated_files` and `artifacts` can each be `null`. Write `message.files ?? []` before looping.

One `FileEntry` serves both file arrays. Five fields appear in both in the example, while `created_at` appears only on the `files` entry, hence the optional marker. No field carries the file's bytes, which come from a separate content endpoint.

`ArtifactEntry` describes an artifact, meaning a versioned document such as code or Markdown that the assistant generated or updated in that response.